**Lifecycle of a shell session behind the Claude API bash tool**

Follow one shell from the first request of a conversation to the last. The bash tool (`{"type": "bash_20250124", "name": "bash"}`) is client-executed: Claude writes a `tool_use` block describing what it wants, the application carries it out on its own machine, and the outcome goes back in a `tool_result` block. No command ever runs inside the Claude API.

*Birth.* The application starts the shell, and it also chooses where. Anthropic hosts no sandbox for client-side tools, so a container or virtual machine exists only if the developer provides one.

*Ordinary turns.* Most requests arrive as `{"command": "<string>"}`. The application runs the string and returns stdout and stderr together as a single result. That string is untrusted model output, so it runs in an isolated environment (a container, a VM or a restricted user account), under timeouts and resource limits, and each command is written to a log.

*Between turns.* The API is stateless and holds no shell. If Claude's third command is meant to run in the same session as its second, the application must have kept that session alive. The text editor tool has a matching rule: the application maintains the filesystem from turn to turn.

*Reset.* Claude may send `{"restart": true}` as `tool_use.input` in place of a command. The handler looks for `restart` first, resets the session, and answers with a confirmation string. Only when `restart` is absent does it go on to read `command`.

| `tool_use.input` | Application's action | Result content |
|---|---|---|
| `{"restart": true}` | Reset the session | A confirmation string |
| `{"command": "<string>"}` | Run it in isolation | Combined stdout and stderr |